**How do I limit which sites Claude's web search can reach?**

Ideally a whitelist plus a few exclusions.

**Answer:** Claude API server tools that access the web, such as web search and web fetch, accept two fields for this: `allowed_domains` and `blocked_domains`. They go on the tool object itself:

```json
{
  "type": "web_search_20250305",
  "name": "web_search",
  "allowed_domains": ["example.com", "docs.python.org"]
}
```

The combination you describe isn't available, though. A request can use `allowed_domains` or `blocked_domains`, but not both. Pick an allow list when you can name every domain Claude should reach, or a block list when you only need to shut out particular ones.